Anthropic's Enterprise AI Transformation Guide for Life Sciences addresses data privacy in clinical research as part of regulatory alignment. It says that when AI touches patient data in clinical trials or real-world evidence, privacy frameworks may apply. The two it names are GDPR in Europe and HIPAA in the United States, offered as examples included among those frameworks.